When a user adding a Claude connector provides no OAuth client ID, and the developer made that field optional, Claude looks for another client identity. It starts with any credentials Anthropic holds for the server URL, moves next to CIMD (Client ID Metadata Document), and ends with DCR (Dynamic Client Registration). A user who skips an optional secret gets a different result: Claude treats the client ID as a public client. Both behaviors apply to connectors with credentials entered at connection time, the `custom_connection` type.